# A pre-flight check in Python for a tool search `tools` array

Tool search on the Claude Messages API loads tools marked `defer_loading: true` only when Claude finds them by searching. Several layout mistakes can be caught before a request is sent. This function inspects individually defined tools, given as plain dicts.

```python
def check_tools(tools):
    problems = []
    deferred = [t for t in tools if t.get("defer_loading")]
    if len(deferred) > 10_000:
        problems.append("more than 10,000 deferred tools")
    if tools and len(deferred) == len(tools):
        problems.append("every tool is deferred")
    for t in deferred:
        if "cache_control" in t:
            problems.append(f"{t['name']}: cache_control on a deferred tool")
    return problems
```

The first test enforces the per-request ceiling of 10,000 deferred tools. The second catches an array in which everything is deferred, search tool included, which the API answers with a 400. The loop catches another 400: `cache_control`, the marker for a prompt cache breakpoint, cannot share a definition with `defer_loading: true`. Move the breakpoint onto a non-deferred tool. A tuned array already has candidates, since its 3–5 most heavily used tools should be left non-deferred.

Some matters fall outside this function. The search input has its own caps, 200 characters for regex patterns and 500 for BM25 queries, but Claude writes that input at run time.

Wording needs human review too. Confirm that names and descriptions are clear, that descriptions use the keywords people use for their tasks, and that the system prompt lists the categories, along the lines of "You can search for tools to interact with Slack, GitHub, and Jira." After launch, watch which tools Claude discovers and adjust descriptions accordingly.